**Questions and answers about the TRES Finance Plugin**

*What is it, and where is it listed?*
It is a plugin for Claude Code that appears in the Claude plugin marketplace. By its own description it is the first official TRES Finance plugin for Claude Code, and its scope is blockchain accounting workflows, ledger management and transaction analysis.

*Which skills does its listing show?*
The listing names six: tres-explorer-tx-to-ledger, tres-erp-rule-suggestions, tres-data-collection-commit, tres-cost-basis, tres-asset-balance-validation and tres-asc845-swap-reprice-skill.

*How does a transaction seen on a blockchain explorer get into the TRES Finance ledger?*
The tres-explorer-tx-to-ledger skill adds it. One situation in which the skill is used is when the user supplies the explorer URL.

*Which explorers are named for that skill?*
Etherscan, Polygonscan, Arbiscan, Basescan, Snowtrace and BscScan are given as examples, and the skill's description ends that list with "etc."

*Which skill helps decide where each kind of transaction is booked?*
That is tres-erp-rule-suggestions. It guides users through creating ERP (enterprise resource planning) accounting rules, and a layered rule engine maps every transaction type to the correct entries in the chart of accounts.

*Who are those ERP rules for?*
They are for crypto organizations on the TRES Finance platform.

*How do these two skills differ?*
The explorer skill handles an individual transaction and places it in the ledger, whereas the ERP skill works at the level of transaction types and the rules that assign them to accounts.